Replaying a saved conversation with its reasoning intact depends on which account sends the replay. For Claude Fable 5.2, two choices work: the account where the conversation was generated, and any account linked to it. A system holding histories from several accounts should route each history accordingly instead of sending all of them through one unrelated account. The reason is an API rule that Claude Fable 5.2 thinking blocks produced by another account are dropped.